An IT administrator wants no snapshots of edited files taken in her company's scripted Claude Code jobs. A developer wrote `false` into the repository's project settings, yet she isn't sure that it binds the `-p` runs and the Agent SDK sessions.

It doesn't. In a non-interactive `-p` run or an Agent SDK session, Claude Code ignores the `fileCheckpointingEnabled` key, which otherwise governs the snapshots that `/rewind` restores from. There is one exception: when managed settings, the ones an organization deploys, set the key to `false`, checkpointing stays off in those sessions.

```json
{
  "fileCheckpointingEnabled": false
}
```

She should place this in managed settings and confirm the version on each machine, because the exception requires Claude Code v2.1.331 or later.